# Archive, delete or remove: choosing the method in the Anthropic TypeScript SDK

Organization resources under `client.organization` in the Anthropic TypeScript SDK do not share one verb for taking something out of use. The right name depends on the resource.

**Use `archive` for workspaces, service accounts and federation rules.** None of the three has a delete method. Archiving is a POST to the item's path plus `/archive`, and it returns the resource's own type:

- `client.organization.workspaces.archive(workspaceID)`: POST /v1/organizations/workspaces/{workspace_id}/archive, returning `Workspace`.
- `client.organization.serviceAccounts.archive(serviceAccountID)`: POST /v1/organizations/service_accounts/{service_account_id}/archive, returning `ServiceAccount`.
- `client.organization.federation.rules.archive(federationRuleID)`: POST /v1/organizations/federation_rules/{federation_rule_id}/archive, returning `FederationRule`.

**Use `delete` for invites.** `client.organization.invites.delete(inviteID)` sends DELETE /v1/organizations/invites/{invite_id} and returns `InviteDeleteResponse`.

**Use `remove` for users.** `client.organization.users.remove(userID)` also issues an HTTP DELETE, on /v1/organizations/users/{user_id}, but the method is not called `delete`. Its result is a `UserRemoveResponse`.

**When only a change is needed**, call `update` with the ID and a params object. Workspaces, service accounts, federation rules and users all have it, as a POST to the item path without `/archive`, returning `Workspace`, `ServiceAccount`, `FederationRule` or `OrganizationUser`. Invites are the exception, with no update method.

**To inspect an item first**, all five resources offer `retrieve` with the ID as the only argument, which is a GET on the item path. An invite comes back as `OrganizationInvite`, and the others as the types named above. A user whose ID is unknown can be looked for with `client.organization.users.list({ ...params })`, a GET on /v1/organizations/users returning `OrganizationUsersPage`; users have no create method.